**The solo agent's system prompt in the orchestrator-pattern notebook**

The system prompt of `solo-researcher`, the single-agent Managed Agents control in the Claude Cookbook orchestrator-pattern notebook, sets an audit-grade verification standard. Every reported fact must come from at least two independent fetches: the authoritative page plus one corroborating source. When two sources disagree, the agent must re-fetch, and it may never carry a fact forward on one source or from memory. The answer must give both source URLs for each fact and explicitly flag conflicts. Before finishing, the agent audits its own answer by listing each claim and checking that it has two cited sources.